After your application runs a command requested through the Claude API bash tool, Claude needs the output before it asks for another command in the same session or completes its answer. Delivering it takes three messages: the user's original message, the assistant message holding the `tool_use` block, and a user message with the `tool_result` for that block. In Python, these go into another `client.messages.create` call that includes `tools=[{"type": "bash_20250124", "name": "bash"}]`. A `stop_reason` of `tool_use` on the reply signals that the cycle repeats.